**Which API paths do the data handling terms for Managed Agents async tools apply to? Only sessions, since that's where I enable the feature?**

The scope is wider than sessions. You do turn on async tools when you create a Claude Managed Agents session, so that the agent keeps working while tool calls run. The data handling terms for this beta feature, however, apply to three endpoints:

- `/v1/agents`
- `/v1/sessions`
- `/v1/environments`

Two terms cover those paths. The feature is not eligible for zero data retention (ZDR), except for self-hosted Managed Agents under Legacy ZDR. It is also not eligible for HIPAA, which is true of all Managed Agents sub-features.